Five product teams at a language-learning app each keep their own vaults of tool credentials. With a server rollback coming, someone suggests that every team export what it can see and paste it into a shared folder.

One caller with wide enough access does the job directly. On self-hosted Claude Managed Agents, rolling back an upgrade starts with saving the API's record of each active `wag` credential. These credentials belong to workload authorization grants, the beta feature through which the server gets an OAuth access token for each agent that calls a protected MCP server.

Because the goal is every active credential, the caller must be able to read every vault. A caller with the `admin` role is one example. Once the records are saved, leave those credentials and their vaults in place, even if an error says to delete a credential.